"Missing required scopes" begins the message that the Compliance API returns when a Console Admin API key (created in Claude Console) is used to list chats. The status is 403 and the body is:

```json
{
  "error": {
    "type": "permission_error",
    "message": "Missing required scopes. Got: ['api:admin', 'read:compliance_activities'] Needed one of: ['read:compliance_user_data', 'read:org_audit']"
  }
}
```

`Got` lists the scopes on the key that was sent, and `Needed one of` lists the scopes that the endpoint accepts. To list chats, create a Compliance Access Key in claude.ai with `read:compliance_user_data`.